A Compliance Access Key isn't a distinct credential type. The term describes an Enterprise Admin API key, the key that a Claude Enterprise organization uses for its management APIs, when the only scopes on it are Compliance API scopes. An Analytics API key follows the same pattern: it is an Enterprise Admin API key whose single scope is `read:analytics`. In both cases, the name comes from the scopes that the key holds.